An untagged statute-of-limitations window in a case chronology is treated by default as `[model knowledge — verify]`. That label is one of four available for legal conclusions, deadlines and computed dates. The others are `[user provided]`, `[computed from: <rule cited with tag>]`, and a research-connector tag, which applies if the material was retrieved in the same session. Every such statement has to carry one of these provenance tags under the `/chronology` skill, which Anthropic publishes as part of the litigation-legal plugin in the anthropics/claude-for-legal repository.